**Q: Honestly, I'm tired. Every single time I ask Claude Code to review a PR, I type out again how I want the feedback organized. Same story with my commit message format. Is there any way to stop repeating myself?**

Yes, write a skill. A Claude Code skill is a markdown file in which you explain a task one time, and Claude then uses that explanation automatically whenever it becomes relevant. Put your preferred feedback structure into one skill and your commit message format into another. The next time you request a PR review or a commit message, Claude picks up the matching instructions by itself, and you no longer need to restate them in the prompt. The same approach works for your team's coding standards.